A language pair is a source language matched with a target language, for example English to Portuguese or Japanese to English. Test performance across such pairs is why one localization company, after evaluating multiple AI models, made Claude one of its five engines. The company is Lokalise, which integrated Claude 3.5 Sonnet. Its CMO, Etgar Bonar, said Claude ranked first among the models tested and consistently gave the best results on all benchmark metrics.